**Design note: why comparing old and new values misses Cowork OpenTelemetry changes**

A change report built on the Claude Compliance API (`GET /v1/compliance/activities`) might drop any `org_cowork_otlp_settings_updated` activity whose previous and new values match. That rule would hide real changes to an organization's Cowork OpenTelemetry export settings, because the activity records some of those settings only in part.

**Endpoint.** `previous_otlp_endpoint` and `new_otlp_endpoint` keep the scheme, host and port of the export endpoint, as in `https://collector.example.com:4318`. The path, query string, user name and password are not recorded. An update that altered only the path therefore produces two identical strings.

**Resource attributes.** In `previous_otlp_resource_attributes` and `new_otlp_resource_attributes`, the marker `<redacted>` means that attributes were set and their value is not recorded. Both fields can read `<redacted>` even though the attributes changed. An empty string does carry a definite meaning, which is that the attributes were cleared. The previous field can also hold `<unavailable>`, meaning that whether attributes were set is not recorded.

**Headers.** The headers field misleads in the opposite direction. `otlp_headers_change` takes `"cleared"`, `"set"`, `"unspecified"` or null, and it never includes header values. The value `"set"` is recorded for any non-empty submission, so resubmitting an unchanged value also yields `"set"`.

**Decision.** The report keeps every `org_cowork_otlp_settings_updated` activity. Matching endpoint strings are labeled "same scheme, host and port", a pair of `<redacted>` markers is labeled "values not recorded", and `"set"` is labeled "headers submitted". None of the three is presented as proof that a value did or did not change.